`/logout` is the first step in moving a Claude Code login on macOS from the plaintext `~/.claude/.credentials.json` file back into the encrypted Keychain. Once the Keychain is writable, run `/logout`, then run `claude` and log in again, which stores the login in the Keychain. Be aware of what logging out removes: credentials such as your login, saved MCP server logins, and plugin secrets are deleted from both the Keychain and the plaintext file. Afterward, re-authorize your MCP servers and re-enter plugin secrets.